Undocumented Claude API functionality, lazy checking of whether a response matches its expected shape, and the difference between "not present" and "present but null" all need more than an ordinary Java field of type `T`. Anthropic's Java SDK supports those three features through one design decision about how fields are typed: they are represented as `JsonField<T>` rather than as the plain type.